**Reading an MCP App tool's full result with no browser**

A CI job or agent that needs everything an MCP App's tool returns does not have to render the app's UI widget. Calling the tool from the command line yields the complete result payload:

```bash
mcp-inspector --cli --transport http --server-url https://example.com/mcp \
  --method tools/call --tool-name <tool> --tool-args-json '{"zip":"10001"}' --format json
```

This is the MCP Inspector in `--cli` mode. The `{"zip":"10001"}` arguments are passed through `--tool-args-json`, and the JSON output is selected by `--format json`.